**Why a slow generator's output never reaches `ant`**

A program that needs longer than 10 ms to produce its first output loses a race with the `ant` CLI. The CLI makes one check of stdin, with a wait capped at 10 ms, and skips stdin completely when it is still empty. Output written afterward is never read. Both ways of streaming from a live command into a Claude API request are exposed to this: the pipe, `cmd | ant ...`, and process substitution, `ant ... < <(cmd)`.